The Zoom Workforce Management API uses the base URL `https://api.zoom.us/v2`. In the endpoint inventory kept by the Zoom plugin in Anthropic's `knowledge-work-plugins` repository (`workforce-management.md`, in the `rest-api` skill), every listed path begins with `/workforce-management/`. A full request address is the base URL followed by one of those paths. Listing forecasts, for example, looks like this:

```
GET https://api.zoom.us/v2/workforce-management/forecasts
```